**Four kinds of MCP server config in the TypeScript Agent SDK**

An agent written with the TypeScript Agent SDK can describe an MCP server in four ways. The `type` value `"stdio"` corresponds to `McpStdioServerConfig`, which takes a `command`. The values `"sse"` and `"http"` select `McpSSEServerConfig` and `McpHttpServerConfig`, both of which take a `url`. An in-process server has the type `"sdk"` and is described by `McpSdkServerConfigWithInstance`. Together the four make up the union `McpServerConfig`.

```typescript
const overSse = { type: "sse" as const, url: "https://example.com/sse" };
const overHttp = { type: "http" as const, url: "https://example.com/mcp" };
```